**`--setting-sources` and project rules**

`--setting-sources` affects whether Claude Code loads project rules, the markdown instruction files in `.claude/rules/`. If you exclude `project` from it, project rules are skipped. The behavior differed in earlier versions. Before Claude Code v2.1.211, rules that load on demand still loaded when `project` was excluded, and that group included path-scoped rules and rules in nested `.claude/rules/` directories.